**Grading RAG answers with a judge model**

End-to-end evaluation of a retrieval augmented generation (RAG) system asks whether the final answer is right, separately from how well retrieval performed. The Claude Cookbook RAG guide (July 2, 2024) automates this with a judge model. In its recorded run, Claude 3 Haiku wrote the answers and Claude 3.5 Sonnet graded them.

For each question, the judge compares a Generated Answer, which the pipeline produced, with a Correct Answer, which is the reference. Its reply has a fixed shape:

```xml
<content>
<explanation>The Generated Answer is correct. ...</explanation>
<is_correct>true</is_correct>
</content>
```

The `<explanation>` tag holds the reasoning, and `<is_correct>` holds either true or false.

Claude 3.5 Sonnet graded on substance in this run. Answers that used different wording, or that added detail consistent with the reference, generally passed. Answers that omitted critical information or contradicted the reference failed.

The treatment of added material was uneven, however. Supplementary detail was usually accepted, yet one answer was failed because it offered an extra method, following the Quickstart guide for API calls, that the judge could not verify against the Correct Answer.

The evaluation covers 100 questions and prints its running accuracy as it proceeds. The recorded run spent about 5 to 8 seconds on each question and printed this line at the halfway point:

```
Processed 50/100 questions. Current Accuracy: 0.8000
```

Those figures belong to the Claude 3 Haiku and Claude 3.5 Sonnet pairing, and a re-run on current models will give different absolute values.